**I restricted Claude Code to Opus and Sonnet with availableModels. What about users who leave the model on "Default"?**

That case is what `enforceAvailableModels` is for. In Claude Code managed settings, the two keys work as a pair to restrict which models sessions can use:

```json
{
  "availableModels": ["opus", "sonnet"],
  "enforceAvailableModels": true
}
```

The `availableModels` list permits only Opus and Sonnet models. Adding `"enforceAvailableModels": true` extends the restriction to the Default option, so Default obeys the list as well. Include both keys in the `managed-settings.json` file you deploy, or in the same JSON delivered through MDM or server-managed settings, and adjust the list to the models your organization wants.